**Governing Claude conversations next to email and collaboration data**

Email and collaboration data often already have a home for governance and compliance work, and Claude Enterprise conversations can be handled in that same place without staff adopting another interface or workflow. The product that does this is Governance, Compliance & Insights, known as GCI, from Mimecast. It obtains the conversations through its integration with Anthropic's Claude Compliance API, which exposes conversation content for Claude Enterprise but not for Claude Platform.